Listing one Model Context Protocol (MCP) server over and over under new names, or presenting a server as though another company endorsed it when it did not, is treated as data meant to confuse or mislead. Spam and off-topic marketing fall in the same category, which is not limited to these cases. Promoting or facilitating unlawful online gambling, disruptive commercial messages or disruptive advertisements is a separate banned activity. All of this is forbidden to developers by the Prohibitions in the Official MCP Registry Terms of Service, which cover the Registry now in preview.